A legal-tech developer feeds very long contracts to Claude from a PHP backend. Her code checks why each response ended, using a list of reasons that she wrote in spring 2026. Any value outside that list lands in an "unknown" bucket, and she wants the long-document case handled properly.

The value to add is the stop reason `model_context_window_exceeded`. A stop reason is the value that says why a response ended, and this one names the model's context window being exceeded. The Anthropic PHP SDK added it as a new stop reason in version 0.39.0, released on 2026-07-23.

She should upgrade to 0.39.0 or later and give `model_context_window_exceeded` its own branch in that check, spelled exactly so. SDK releases before 0.39.0 predate the addition.